**Timeline: a second organization and the Claude Code keys that came with it**

This scenario follows a company whose Commercial organization holds a Legacy ZDR arrangement for the Claude API. ZDR, or zero data retention, means that prompts and responses are not stored at rest after the API response returns, apart from what law or misuse prevention requires.

**Starting point.** Developers run Claude Code with pay-as-you-go API keys from that organization. The Legacy ZDR arrangement is the condition for coverage on this path, so their use is covered.

**A team spins off.** The company creates a second organization under the same account and issues the new team pay-as-you-go keys from it.

**The gap.** Claude Code use on the new keys has no ZDR coverage. Enablement is done organization by organization, and sharing an account with a covered organization passes nothing along.

**The fix.** The company asks its Anthropic account team to enable ZDR for the second organization as a separate step. A Claude API customer requesting ZDR for the first time would go to the Anthropic sales team at claude.com/contact-sales.

**After enablement.** Both organizations now hold the arrangement, and Claude Code on either set of keys is covered. One category of data can still sit outside it. Wherever metrics logging is turned on in Claude Code, productivity data such as usage statistics is exempt from ZDR, and it may be retained.